Rocket Money does not design only for today's models when it plans products such as Rowan, its Claude-based financial assistant. Aaron Dignan, VP of Product & AI, told Anthropic the company assumes models get 10-20% better over the next couple of years, even without AGI or ASI (artificial superintelligence). The team then asks what managing money looks like in that world and makes its product bets accordingly.